**New to agent design here. When people combine Claude models, what shapes do those systems usually take, and what actually gets passed between the models?**

Two shapes come up most often, and they differ in what is handed over. The first is an executor with an advisor: the executor carries out the task and escalates the hard decisions to the advisor. The second is an orchestrator with workers: the orchestrator delegates bulk work to lower-cost worker models. So one pattern passes difficult choices along, and the other passes volume along. Both are multimodel strategies on Claude Platform, which means they pair a lower-cost model with a frontier (top-capability) model so that the lower rate covers most of the tokens.